# Briefing: What Claude Cookbooks May Turn Away, and Other Places to Go

**Subject.** The issue guidelines of Claude Cookbooks, the `anthropics/claude-cookbooks` repository on GitHub, describe two kinds of submission that may not move forward.

**Proposals that are generally not accepted.** The maintainers name four categories. One is a translation of an external framework or project into the SDK. Another is a notebook that primarily promotes an external tool or service. A third is content that repeats what official documentation already covers. The last is a proposal that lacks a concrete implementation plan.

**Issues that may be closed without response.** The code of conduct expects every contributor to be respectful and constructive. It states: "Issues that are spam, off-topic, or violate community standards may be closed without response."

**Where finished projects belong.** A developer who wants to share something built with Claude is pointed to two communities as the best places to showcase it. On Anthropic's Discord, the channel is #share-your-project. On Reddit, the community is r/ClaudeAI. The guidelines describe these as great for feedback, for connecting with other developers and for showing work.

**Where to get help.** The guidelines list three addresses:

| Need | Address |
|---|---|
| Documentation | docs.claude.com |
| Discord | anthropic.com/discord |
| API status | status.anthropic.com |